The Anthropic account team is the contact when an Enterprise Frontier Safeguards (EFS) feature that a platform depends on is not active for a customer and the platform's own actions don't explain it. The condition to confirm first is that the customer's eligibility mark was not removed by the platform. During a status check of the user profile, the reading that triggers this question is `inactive`. Customers receiving zero data retention (ZDR) in place of EFS are an exception with their own stopping rules.